Sofia's sales team works with Claude in open channels, but she has a sensitive matter she would rather take up with the AI alone, without posting it where colleagues read.

Anthropic's article "Building effective human-agent teams" (June 24, 2026) favors working in public but acknowledges that some interactions are sensitive and need to stay private between a single human and AI. It gives two routes. With Claude Tag, Sofia can send @Claude a direct message. Alternatively, she can use the existing Claude.ai or Claude Cowork applications. According to Anthropic, these tools give Claude access to private information via the user's personal MCP connectors, the user's own links to that information, and the conversation and whatever the user shares with the agent remain private.